To export OpenTelemetry data from Claude Tag sessions, or to limit a telemetry setup to the Claude Code sessions of a single Anthropic-hosted cloud environment, put the telemetry variables on that environment itself. The tradeoff is visibility: every person who uses the environment can read what is stored there. For that reason, secrets stay out, including any collector token passed through `OTEL_EXPORTER_OTLP_HEADERS`. The feature that does this scoping is the cloud environment's environment variables.